Fallback credit, in beta on the Claude Messages API (`fallback-credit-2026-07-01`), changes how one part of a cross-model retry is billed. Prompt caches are per model, so retrying a refused request elsewhere means writing the conversation into the new model's cache, and a write is priced above a read. When the retry carries the token returned by the refusal, the portion that the first model read from its cache is charged at the read price. Billing stays normal for the refusal itself and for the retry's remaining tokens.